**Timeline: one compliance gap in the regulatory-legal plugin**

This sequence follows a gap, a regulatory requirement that a policy does not fully meet, through the gap-surfacer skill in Anthropic's claude-for-legal repository.

1. **Discovery.** The policy-diff skill finds the gap. Gap-surfacer tells Claude to append it to `gap-tracker.yaml`, first checking for a duplicate, since the same requirement against the same policy counts once.

2. **First status report.** With its deadline still distant, the gap sits under 🟡 Open. The report recommends `/regulatory-legal:policy-redraft`, which prepares a marked-up redraft with `[verify]` tags and a summary of changes. The policy owner reviews that proposal; the original documents are not edited.

3. **Deadline approaching.** A gap still open within 30 days of its due date appears under 🟠 Due in <30 days and may be among the top 3 named in the report's bottom line. Reminder times are written to the tracker to prevent repeat nags. If several reminders are due together, Claude must preview the batch and receive a yes before sending.

4. **Deadline missed.** Claude flags the gap under 🔴 Overdue, provided that the rule's status is verified, and previews a Slack direct message that waits for confirmation. A pre-rule `comment-decision` item that lapses with no comment filed also prompts a request that the owner mark it `risk-accepted` or `closed`, with a note.

5. **Resolution.** After closure, the gap can appear under Recently closed, which shows the last 5 with their resolutions. The report's summary lines cover the oldest open gap, gaps by owner and owner notifications sent.